**Offering an MCP server's tools later without touching `tools`**

To give Claude a calendar server's tools after a Messages API conversation has begun, while leaving the `tools` array as it was, take two steps. First, put the MCP connector server's connection details in `mcp_servers` under the name `calendar`. Second, add this system message to the end of `messages`:

```json
{"role": "system", "content": [{"type": "tool_addition", "tool": {"type": "tool_definition", "definition": {"type": "mcp_toolset", "mcp_server_name": "calendar"}}}]}
```

From there onward the server's tools can be used. This beta mechanism is a `tool_addition` block that defines an `mcp_toolset`, and it depends on `inline-tools-2026-09-15` plus a single `mcp-client` header (`mcp-client-2026-09-15` or `mcp-client-2026-11-21`).